A documentation helper that should read only its own product's sites needs a list of permitted domains, while an assistant that should merely avoid a few sites needs a list of forbidden ones. Claude's web fetch tool on the Claude API offers `allowed_domains` for the first goal and `blocked_domains` for the second. Combining the two is not possible, so pick one. The documentation helper would use this:

```json
{
  "type": "web_fetch_20250910",
  "name": "web_fetch",
  "allowed_domains": ["example.com", "docs.example.com"]
}
```